Before adding anything new to his nonprofit's AI setup, Kwabena, the IT coordinator, keeps a written inventory of what each addition exposes. A colleague on the web team has asked for a way to analyze visitor behavior in plain language, and he needs the exact tool names for his list.

The colleague's request points to the Zoho PageSense MCP connector on the Claude marketplace, whose listing says it lets AI assistants analyze and optimize website visitor behavior using natural language. The connector provides four tools:

```
ZohoMCP_executeTool
ZohoMCP_getFeatures
ZohoMCP_getSchema
ZohoMCP_listTools
```

All four names begin with the prefix `ZohoMCP_`, followed by `executeTool`, `getFeatures`, `getSchema`, or `listTools`. Kwabena can copy these four entries into his inventory under Zoho PageSense exactly as they are written here.